**Creating a Python client without passing an API key**

Python code that calls the Claude API does not have to hand its key to the constructor. A client built with empty parentheses still has a place to get the key from:

```python
from anthropic import Anthropic

client = Anthropic()
```

When `api_key` is left out, the `Anthropic` client in the Anthropic SDK for Python falls back to its default and reads the key from an environment variable. The variable to set is `ANTHROPIC_API_KEY`.